The `@mcp.prompt` decorator defines a prompt in a Python FastMCP server, a server built for MCP (Model Context Protocol). A prompt is a pre-built set of messages that clients can request. The decorator takes a `name` and a `description`, and the function that it decorates returns `list[base.Message]`, where `base` comes from `mcp.server.fastmcp.prompts`.

```python
@mcp.prompt(
    name="format",
    description="Rewrites the contents of a document in Markdown format",
)
def format_document(
    doc_id: str = Field(description="Id of the document to format"),
) -> list[base.Message]:
    # Return a list of messages
```